A bare number does not tell a business owner why a prospect sits where it does on a list. An entry like this one is labeled bad in the scoring guide for lead-finder, a skill in Anthropic's Small Business plugin:

```
Ridgeline Property Group — score 8.4
```

Lead-finder instead directs Claude to give the rank and its reason, since owners have no wish to see a weighted formula. The guide's better version of the same illustrative lead states its rank, the company's size and distance, a dated permit filing, poor reviews of its current vendor and a named contact with a verified direct line.